**Controlling resource names, secret paths and log retention**

By default, AWS resource names in the demo stack begin with `claude-code`, the environment suffix is `reinvent`, and the CloudWatch log retention period is `7`. The prefix is changed through `projectName`. The suffix, which affects secret paths and the stack name, is changed through `environment`, and retention through `logRetentionDays`. All three are CDK context variables, supplied at infrastructure deploy time in the form `--context key=value`, for the stack in `riv2025-long-horizon-coding-agent-demo`, Anthropic's unmaintained AWS re:Invent 2025 demo repository.